Which component writes the new account row? A developer on a warehouse stock tracker faces this question while planning for people who add the tracker's connector in Claude without ever having registered.

In signing in with Claude, a beta feature, the job belongs to the connector's authorization server, the component that handles the connector's login. When someone adds the connector from its listing or from a chat suggestion, a dialog box in Claude offers **Continue with Claude**. The authorization server then signs the person in with Claude and creates their account. Afterward, the person returns to Claude with the connector connected. The developer therefore plans the account-creation work in that server. One more task goes on the list: asking Anthropic to turn the dialog box on, because it is off for the listing until then.